**After the client approves more money, what else must be sent?**

A patent-search service bills law firms per search. When an agent's search stalls at its spending cap, the firm approves a new amount. The developer planned to apply that amount, then send the agent a nudge, and also to refuse any figure below the original limit.

On Claude Managed Agents both extras are unnecessary. A session paused with `stop_reason: budget_reached` picks up its paused work automatically as soon as an update to its budget is accepted, so no follow-up event is needed.

The old cap is also the wrong yardstick. The new budget has to exceed the consumed list cost, which the `session.usage` event and the session object's `usage` field report. Provided it does, the value may be higher or lower than the previous cap. Budget amounts are in cents: "500" is $5.